A medical affairs manager hears that a treatment seemed to work better in patients with severe disease and wants to feature that result in the study report. The clinical-trial-protocol skill in Anthropic's life-sciences repository limits how such a result is presented. Subgroup analyses are exploratory and are not adjusted for multiplicity, even though multiple subgroups are tested, so they carry a risk of false positives and are interpreted with caution. They are reported in the exploratory analyses section, clearly labeled as exploratory, with limitations acknowledged. If the p-value for the treatment × subgroup interaction is below 0.10, the report describes the difference and notes its exploratory nature. The manager's finding belongs in that section under that label.